**Duplicate connections traced to a slow webhook reply**

Duplicate connections in a live Zoom media backend can start with a webhook handler that does its work first and answers afterward. Zoom retries when the reply comes late, and duplicates follow. Sending the 200 response before any processing avoids that chain. The rule is given for Zoom Realtime Media Streams (RTMS) by zoom-rtms, a reference skill in the Zoom Plugin in the anthropics/knowledge-work-plugins repository, which summarizes the failure as "Delayed response -> Zoom retries -> duplicate connections".